**AWS configuration files stored outside the default location**

Some organizations keep AWS configuration files somewhere other than the usual place (`~/.aws/config` for macOS and Linux, `%USERPROFILE%\.aws\config` for Windows). When Claude Desktop on 3P reaches Amazon Bedrock through a named profile defined in such files, the administrator tells the app which folder holds them. The key takes the containing directory, and its name is `inferenceBedrockAwsDir`.